**I'm in back-to-back meetings most days. What happens if Claude Duet needs my sign-off on something and I don't see it for hours? Does the whole job stall?**

The rest of the job keeps moving. When Claude Duet (research preview) checks with you before an important action, such as sending an email or making a purchase, it shows you what it's about to do and waits for your approval on that action. If you can't approve right away, it finishes the rest of the task and brings the approval back to you later.

Read the draft or request before you confirm it, because Claude Duet can get things wrong during the research preview. Keep in mind, too, that it doesn't ask in every case. A task you've scheduled, for instance, may run without checking with you first.